Prompts and responses stay out of Apple's view when a Swift app calls Claude by way of the Foundation Models framework. The reason is the route a request takes: it leaves the app and goes straight to the Claude API, and Apple has no place along that path. This is how the beta package Claude for Foundation Models behaves, even though the app code is written against Apple's own session API.